A volunteer who organizes a neighborhood emergency drill keeps the plan on a board in Zoom. He wants to read what is on it from Claude, store revised material on it, and clear out an outdated part, while keeping the board itself.

In Zoom Whiteboard for Claude, three tools work with whiteboard content. `whiteboard_content_get` retrieves content, `whiteboard_content_save` saves it, and `whiteboard_content_delete` deletes it. Their shared prefix, `whiteboard_content_`, sets them apart from the tools that act on a whiteboard as a whole, such as `get_a_whiteboard`, `update_a_whiteboard_metadata` and `delete_a_whiteboard`. For his drill plan, the content tools are the matching set: get to read it, save to store his revisions, and delete to remove the outdated material.